# How to check a Claude Code plugin before submitting it to Anthropic's directory

Anthropic's directory runs checks on each submitted plugin, and `claude plugin validate` can run a subset of them from your shell.

**1. Run a plain validation.**

```bash
claude plugin validate ./my-plugin
```

Look for the section that starts `Plugin directory checks for`. It lists findings, such as a missing README. In a plain run, these findings leave the verdict line and the exit code alone, so the run can pass while findings are listed.

**2. Make the findings count.** On Claude Code v2.1.305 or later, add `--profile directory`:

```bash
claude plugin validate ./my-plugin --profile directory
```

The run now fails on problems that would get a submission refused. It exits `1`, and the verdict line starts `Validation failed (--profile directory`. The command covers only part of what the directory checks on a submission.

**3. Read any `Advice` block.** From Claude Code v2.1.295, the validator prints this block when the plugin's README has no line that installs the plugin from a marketplace. It names the README and offers a line to add, for example:

```text
/plugin install deploy-helper --marketplace acme/tools
```

That form installs in one step on Claude Code 2.1.275 or later. Advice is neither an error nor a warning, and the verdict stays the same whether or not it appears.

**4. Clear the advice.** Paste the suggested line into the README that the block names, then run `claude plugin validate` again. One exception applies: a suggestion that contains the placeholder `<owner>/<repo>` doesn't clear the advice when pasted unchanged. Get the marketplace's real source first.